# A genuine token is not yet an allowed agent

Self-hosted Claude Managed Agents can attach an agent token to an agent's MCP calls. The token is a short-lived JWT, signed by your server, that names the agent. The receiver (an MCP server or gateway) has two questions to answer: whether the token is genuine, and whether this agent may come in.

Most of the required checks settle the first question. The signature has to verify, `iss` and `aud` have to match the issuer URL and the receiver's audience, `exp` has to be in the future while `iat` is not, the header's `typ` has to read `agent+jwt`, and `token_use` has to read `agent`. The remaining check settles the second: an access rule must allow the token's `agent_id`. A request is accepted only when all of them hold.

The access rule cannot be skipped, because the author of any agent can ask for a token for the receiver's audience. An agent that nobody meant to admit can therefore present a correctly signed token. The `agent_id` claim holds the agent's ID in the API, and per-agent rules are built on it. A subagent needs a rule for its own ID.

The `urls` listed for each audience under `agent_identity` in the server's settings do a different job. They restrict where the server sends a token. That matters because a token's holder can act as the agent at that audience until expiry, so only MCP servers with an operator you trust should receive one.

Single sign-on can add `actor_sub` and `actor_iss` to a tool call's token, naming the caller that created the session. These claims record who started the session. They are no evidence that the caller approved the call, since the model chooses each call.